Meeting briefings made from live data in seconds rather than hours, and new reps who begin with "a full picture of the law firms we serve," are results reported by Chief Financial Officer David Eckstein. A workday that can open with pipeline review finished and account history in place, freeing time for customer conversations, is what President and Chief Revenue Officer Alexa Vignone described. Both executives, quoted on Anthropic's Claude for sales page, credited Salesforce in Claude.